When `/status` in Claude Code reports a skill from the organization's own marketplace as ignored, the marketplace's entry may not meet the conditions for its type. For a marketplace on GitHub that is allowed through the managed allowlist, compare two values: the path used when the marketplace was added and the path written in the allowlist. They should be identical, or absent on both sides. The value to check is the `path` field of the `github` entry in `strictKnownMarketplaces`.